A sales operations lead reports that several accounts have vanished from an export, and separately that one lookup has become slow. The administrator handling both tickets can use two variants of the query endpoint listed in the Salesforce REST API reference of Anthropic's claude-tag-plugins repository. `GET /queryAll` works the same way as `GET /query`, which runs a query in SOQL (Salesforce's query language), but it also includes archived records and soft-deleted ones, those with `IsDeleted=true`. Rerunning the export query there shows whether the missing accounts were soft-deleted. For the slow lookup, `GET /query?explain=<soql>` returns the query plan, which covers index usage, cost and cardinality and is meant for diagnosing slow or selective queries.

```
GET /queryAll?q=<soql>
GET /query?explain=<soql>
```